`web_fetch` and `web_search`, the Claude Managed Agents (beta) built-in tools for fetching a URL and searching the web, are not available on Amazon Bedrock. An alternative exists for search. An agent on Amazon Bedrock can use the Web Search Tool from AWS, which it reaches through Amazon Bedrock AgentCore Gateway.